IP allowlisting, tenant restrictions, and session security settings are access-security controls for admins of a Claude organization. The Help Center documents each one: "Restrict access with IP allowlisting," "Enforce tenant restrictions," and "Configure session security settings." IP allowlisting is the control used to restrict access. Claude Academy links all three articles in the reference list of its "Set up and govern Claude" page.